**Decision guide: where a question fits in the Light connector for Claude**

The Light connector in the Claude marketplace lets Claude work with a user's data in Light, a finance platform, scoped to that user's account and permissions. Many requests are questions rather than edits, and the kind of question points to the part of the connector that applies.

**Is the question about what the company's rules say?** Claude can answer from the user's company policy. The connector lists `query_policy` among its tools.

**Is it about how Light itself works?** Light help articles are the second body of material from which Claude can answer questions. Two tool names refer to them, the plural `get_help_articles` and the singular `read_help_article`. The tool list also has `create_support_ticket`.

**Is it about an account, a tax code or a report?** Searching the chart of accounts (the company's list of bookkeeping accounts) and searching tax codes are both listed capabilities, and `search_accounts` is a listed tool. Financial reports can be run and edited on request, scoped to the user's company.

**Does it involve documents or files?** The tool list includes `list_documents`, `read_documents` and `attach_files`.

**Does it fall under none of these?** Other names on the list are `google_search`, `get_batch_operation_status` and three skill tools: `load_skill`, `delete_user_skill` and `delete_system_skill`. The marketplace listing gives these names only, with no description of each tool's inputs or results.